Why can two Claude API requests with the same model and the same shell tool differ in token count? One reason is the text sent back in `tool_result` blocks. Standard output and standard error from a command consume tokens, an error such as `bash: /root/sensitive-file: Permission denied` consumes them, and so do the contents of a large file. All of this is additional to the tokens for the bash tool's definition.